**Precise stop sequences**

A stop sequence is a string that ends Claude's response and is itself omitted from the output, so a more precise one leaves cleaner text. The Claude Academy course on Claude with Google Cloud's Vertex AI compares two for the prompt "Count from 1 to 10", using its Python `chat` helper, which passes them to the request:

```python
answer = chat(messages, stop_sequences=["5"])    # "1, 2, 3, 4, "
answer = chat(messages, stop_sequences=[", 5"])  # "1, 2, 3, 4"
```

The second includes the comma and space, so they are not left trailing.